Copying a C# Claude API client does not lose its credential, `BaseUrl` or `ExtraHeaders` in SDK v13, provided the modifier passes no credential. Those three carry over even if a new `ClientOptions` object is returned. To give the copy a token in place of a key, set `AuthToken = token` and leave out `ApiKey = null`, because the passed credential displaces whatever kind the client held. The method behind both behaviors is `WithOptions`, though v13-dependent cloud platform clients disregard an `ApiKey` or `AuthToken` given to it.